**Headers for deleting a vault credential**

*Writing a wrapper. Which headers does the Claude API's credential delete call accept?*

The Delete a Credential endpoint (`DELETE /v1/vaults/{vault_id}/credentials/{credential_id}`, in beta) lists three headers, and all three are marked optional:

- `anthropic-version`, a string
- `anthropic-beta`, an array of AnthropicBeta values
- `anthropic-workspace-id`, a string

Type your wrapper accordingly, with the beta header as a list and the other two as single strings. Although they are optional, Anthropic's example requests all send `anthropic-version: 2026-10-21` and `anthropic-beta: managed-agents-2026-04-01`. The example for Claude Platform on AWS also sets `anthropic-workspace-id`.